**How do I get the server log from self-hosted Claude Managed Agents 0.20.0 into our OpenTelemetry collector, and is there anything to know before I switch it on?**

Set the environment variable `OTEL_LOGS_EXPORTER` to `otlp`. A 0.20.0 server then sends its log to your OpenTelemetry collector. Before you enable it, be aware that lines in the server log can identify people, and those lines are what the collector receives.

The version matters here. Release 0.18.0 ignores `OTEL_LOGS_EXPORTER`, so an `otlp` value left over from that release starts exporting the log once you run 0.20.0. Unset it if you don't want that. Spell the value carefully too, because 0.20.0 doesn't start with a value other than `otlp`, `console`, or `none`.